**What you configure yourself and what you request on Claude in Microsoft Foundry**

Some parts of a Claude setup on Microsoft Foundry are settings in your own hands. Others depend on eligibility, approval, or an invitation.

**Yours to configure: deployment names.** A deployment is a model instance that you call through the API. Its name defaults to the model ID, such as `claude-sonnet-5-6`. You can create further deployments under custom names in the Foundry portal to separate configurations, versions, or rate limits, and requests must then send the custom name as `model`.

**Yours to configure: authentication.** After Microsoft Entra ID authentication is enabled on the resource, the Python SDK's `AnthropicFoundry` client accepts a token provider in place of an API key. This example calls a deployment named `my-claude-deployment`:

```python
from anthropic import AnthropicFoundry
from azure.identity import DefaultAzureCredential, get_bearer_token_provider

client = AnthropicFoundry(
    resource="example-resource",
    azure_ad_token_provider=get_bearer_token_provider(
        DefaultAzureCredential(), "https://ai.azure.com/.default"
    ),
)

message = client.messages.create(
    model="my-claude-deployment",
    max_tokens=1024,
    messages=[{"role": "user", "content": "Hello!"}],
)
```

**On request: data handling arrangements.** There are two. HIPAA readiness is for organizations that handle protected health information (PHI), and Claude in Microsoft Foundry is an eligible service if the requirements are met. Legacy zero data retention (Legacy ZDR) is open to eligible customers and needs Anthropic's approval.

**By qualification: zero retention on Covered Models.** Covered Models, Claude Opus 5.6 among them, require 30-day data retention. The exception is for customers who qualify to use them with zero data retention, which is a question for the account team.

**By invitation.** Claude Mythos Preview is a research preview that Foundry makes available to invited customers.